A core facility analyst processes both human and mouse samples and wants one set of filtering lines that removes poor cells from either species before modeling.

For RNA quality control of CITE-seq data (RNA plus surface proteins), the totalVI reference in the scvi-tools skill of Anthropic's Bio-Research plugin flags mitochondrial genes by prefix: `MT-` for human, `mt-` or `Mt-` for mouse. It computes metrics with scanpy, keeps cells with `n_genes_by_counts` above 200 and `pct_counts_mt` below 20, and filters genes with `min_cells=3`:

```python
adata.var['mt'] = (
    adata.var_names.str.startswith('MT-') |
    adata.var_names.str.startswith('mt-') |
    adata.var_names.str.startswith('Mt-')
)
sc.pp.calculate_qc_metrics(adata, qc_vars=['mt'], inplace=True)

adata = adata[adata.obs['n_genes_by_counts'] > 200].copy()
adata = adata[adata.obs['pct_counts_mt'] < 20].copy()

sc.pp.filter_genes(adata, min_cells=3)
```

Checking all three prefixes lets the same code serve her human and mouse datasets.